**Q: New to Go here. I cloned anthropic-cli and want the cma-dispatcher binary. Which directory and command?**

Build it from the `sandboxes` directory of the anthropic-cli repository. `cma-dispatcher` is the Go program that polls a Claude Managed Agents environment's work queue and gives each session a sandbox pod in Kubernetes. These commands compile it and run the tests:

```sh
cd sandboxes
go build -o bin/cma-dispatcher ./dispatcher/cmd/cma-dispatcher
go test ./...
```

The `-o` option puts the binary at `bin/cma-dispatcher` inside `sandboxes`, and the package path `./dispatcher/cmd/cma-dispatcher` is relative to that same directory. To check the result, run `bin/cma-dispatcher -version`, which prints the version without needing an environment key or a cluster.